Partway through merging a very large collection of tumor samples, a biotech analyst sees her job stop with a memory error. She is training scVI, the unsupervised model for batch correction in single-cell RNA-seq. The scvi-tools skill in Anthropic's bio-research plugin lists this failure in its troubleshooting table for scVI and scANVI, the related model that uses cell type labels. The table attributes memory errors to having too many cells and suggests two remedies: reduce `batch_size` and use a GPU. The `batch_size` value is passed to `model.train`, as in the skill's standard scVI workflow:

```python
model.train(
    max_epochs=200,
    early_stopping=True,
    early_stopping_patience=10,
    batch_size=128
)
```

To follow the advice, she lowers `batch_size` from the value that her failed run used and moves training to a GPU.